Round after round can go into harness fixes that never help, because the real defect lies in how the eval grades: the rubric or an expected value is wrong. If this is caught while reviewing the baseline of a Claude-powered app, the correction skips any new model calls. After the rubric or ground truth is fixed, the judge alone goes back over the transcripts already saved. The `/claude-api hillclimb` workflow calls this re-grading the baseline in place and completes it ahead of round 1.